What can you still learn about a text project document that now returns 404 from the Claude Compliance API? You can confirm deletion by its absence from the current attachments, listed by `GET /v1/compliance/apps/projects/{project_id}/attachments`. Some metadata also survives: the person who uploaded it, the time, and the project that received it, though not what the document was called. Those details come from the `claude_project_document_uploaded` activity record.